`sandbox.filesystem.allowRead`, which re-opens paths for reading by sandboxed commands, can be set in any Claude Code settings file: user, project, local or managed. Project settings (`.claude/settings.json`) and local settings (`.claude/settings.local.json`) carry limits. In those two files, Claude Code ignores an entry that names a credential location hidden by default, and it ignores an entry for a path inside such a location too.